# What a Schwab Read Leaves Out

In Anthropic's GitHub repository anthropics/claude-for-financial-advisors, the file `providers/schwab/read-accounts.md` sets out how the Claude for Financial Advisors plugin reads Schwab, a custodian. A read may cover a household's accounts, balances, positions, tax lots, gains, transactions, money movement or alerts. The file is limited to what is particular to Schwab's answers and leaves everything else, including the fields filled and the status returned, to the read's own instructions. Part of it concerns data that Claude receives from Schwab and does not pass on.

Some values are never returned. Schwab identifies each account by a masked number, such as `****1234`, and an `accountKey`. Tools that take an account need the key, since the masked number is not a valid input, but the key lasts only for the current conversation and may not appear in a field. Position, lot, transaction, alert and feed IDs are excluded as well. A taxpayer ID is excluded even when masked.

One value is returned in part. The counterparty on a money movement can include a bank account number. The rules tell Claude to give the counterparty's name and to mask any account number in it.

Contact details depend on the advisor's request. Schwab returns email addresses, phone numbers and mailing addresses in full, and they appear in account profiles, document preferences and the status feed. Claude is instructed to keep them out of every field and document unless the advisor asked for them. When an advisor does ask what contact details Schwab has on file for a client, Claude gives the ones Schwab returned.